A student who used to write software wants to open his study cards in a text editor, and he asks where they live and whether a big collection will cause trouble. The flashcards skill in the law-student plugin of Anthropic's claude-for-legal repository keeps one markdown file per subject, under `~/.claude/plugins/config/claude-for-legal/law-student/`:

```
flashcards/
└── [subject]/
    └── cards.md
```

Every card is markdown, and its metadata sits inline on the card itself: the bucket (its stage, from new to mastered) along with fields such as `Last reviewed` and `Next review`. The skill acknowledges a limit. This format is not optimal for very large decks, meaning over 500 cards, but it is fine for typical law school deck sizes.